**My Mac's Keychain is writable again. Claude Code had saved my login to the plaintext `~/.claude/.credentials.json`. How do I get it back into the encrypted Keychain, and will I lose anything?**

Run `/logout` in Claude Code, then run `claude` and log in again. The new login is stored in the Keychain. Do this only once `claude doctor` no longer lists the `macOS Keychain is not writable` warning.

You will lose some saved credentials. Logging out removes credentials such as your login, saved MCP (Model Context Protocol) server logins, and plugin secrets, and it clears them from both the Keychain and the plaintext file. After you sign back in, re-authorize your MCP servers and re-enter your plugin secrets.